**Who leads AI at Travelers, and how does that person describe working with Anthropic?**

Matt Gorman is Chief AI Officer at Travelers, and Anthropic's case study on the company quotes him on the relationship. He said the partnership with Anthropic "is important to how we execute on AI at scale." He also described how the two sides combine: Travelers pairs Anthropic's "leading assistants and models with Travelers' proprietary data and expertise to help drive our agenda across the enterprise." In Gorman's account, then, Anthropic contributes the assistants and models, while Travelers contributes its own data and expertise.